Over several releases, a screenplay feedback service used Claude Sonnet 4.6 for quick notes and stepped its full-script reviews through Claude Opus 4.6, Claude Opus 4.7 and Claude Opus 4.8. Its developer wants Anthropic's in-depth document beside each model name in the team handbook and is unsure how many links that takes.

It takes four, since each of these models has its own system card (Anthropic's detailed documentation of a model). Sharing the version number 4.6 does not put Opus and Sonnet in one document.

| Model | System card |
|---|---|
| Claude Sonnet 4.6 | https://www.anthropic.com/claude-sonnet-4-6-system-card |
| Claude Opus 4.6 | https://www.anthropic.com/claude-opus-4-6-system-card |
| Claude Opus 4.7 | https://www.anthropic.com/claude-opus-4-7-system-card |
| Claude Opus 4.8 | https://www.anthropic.com/claude-opus-4-8-system-card |

All four also appear on the Claude Platform "Model cards" page.